**What's the difference between a connector and a plugin in Claude for Government? The Config page has a card for each and I don't know which one I need.**

They do different jobs. A connector lets Claude reach another service, such as Microsoft 365 or a system that your agency runs itself. A plugin is a package of skills and commands for Claude Desktop.

If your goal is for Claude to work with an outside service, set up a connector. When you have a plugin file containing skills and commands that you want members to have in Claude Desktop, add it as a plugin. Administrators add their own connectors with Add connector on the Connectors card, and plugins with Add plugins on the Plugins card.